# How project tags errors are structured in the Claude Admin API

The Admin API endpoints for project tags (beta) report failures in the standard error shape. A project tag pairs a tag key with a value on a project, and the tag keys are defined in claude.ai's settings. Many `400` and `403` responses add a machine-readable cause at `error.details.error_code`:

```json
{
  "type": "error",
  "error": {
    "type": "invalid_request_error",
    "message": "tags: every key must name a tag key defined in claude.ai's settings",
    "details": {
      "error_code": "unknown_tag_key"
    }
  },
  "request_id": "req_018EeWyXxfu5pfWkrYcMdjWG"
}
```

In this response, `unknown_tag_key`, a `400` error, says that a name in the request's `tags` doesn't match any tag key in the organization. Listing the tag keys and matching `key` exactly resolves it.

The `details` object isn't always present. Most other errors, `404` errors among them, leave it out, and a `400` or `403` can also come with no code. The presence or absence of a code points to different causes.

For a `403`, the code `ip_not_in_allowed_range` means that the request originated outside the organization's IP allowlist and has to be sent from an allowed address. A `403` with no code concerns the credential instead: the Admin API key lacks the scope that the request needs.

For a `400` with no code, there are three kinds of cause to check. The body or a query parameter may be malformed. The request may break the limit on tag keys in a request or on tags on a project. Or an ID may lack a prefix that the endpoint expects, as happens with the ID in a classic project's URL.